# Comparison: what legal asks tax, finance and HR about pay and equity

Equity and the cost of employment come up with three different internal advisers in Step 3 of the international-expansion skill, which is part of the employment-legal plugin in Anthropic's claude-for-legal repository. Each function receives its own version of the question.

| Function | Equity questions | Other questions from legal |
|---|---|---|
| Tax counsel | How are RSUs (restricted stock units) and options taxed in the country? Is local tax counsel needed to advise employees at grant and vesting? | Does the hire create a permanent establishment (PE) or taxable nexus before an entity exists? What is the exposure window if hiring starts with the PE question open? Which intercompany services agreement would a subsidiary need with the US parent? |
| Finance / Payroll | How will grants be administered for employees there? Has anyone modeled employer-side tax withholding at vesting? | Is a local payroll provider identified, or does the employer of record (EOR) handle payroll including local social contributions? Are pension, social insurance and healthcare contributions budgeted in the comp model? |
| HR / Total Rewards | Is the standard equity package competitive in this market, or does local practice differ significantly? | Which benefits are legally mandatory and which are market-standard? |

The benefits question has a stated purpose: the company should not accidentally promise more than is required or less than the market offers. HR's tasks, due before an offer is made, are benefits benchmarking, compensation benchmarking against the local market, and confirming mandatory versus supplemental benefits. Finance works to a different deadline, the first paycheck, and its tasks include local banking if the company sets up an entity.